The ClinicalTrials.gov registry, which Claude searches through its ClinicalTrials.gov connector, is subject to two timing rules for the data it receives. All interventional trials of FDA-regulated products must be registered before enrollment begins, as required by FDAAA 801. Results must then be submitted within one year of study completion. Study sponsors supply the registration data that the connector returns to Claude.